After a week in the meetings part of Zoom's JavaScript package, a freelance developer has to move on to user management and wonders how much will be unfamiliar. The Rivet Reference Map in the partner-built Zoom plugin (repository anthropics/knowledge-work-plugins) describes a common layout for the modules of `@zoom/rivet`, Zoom's Rivet package.

According to the map, each module generally exposes one or more `*Client` classes, an `*Endpoints` wrapper class, an `*EventProcessor`, the two receivers `HttpReceiver` and `AwsLambdaReceiver`, and shared option, type and error surfaces. The asterisk stands for the varying first part of the class name. Going from Meetings to Users, the developer can therefore look for the same kinds of pieces. The map says "generally", so the exact classes of the Users module are worth confirming in the TypeDoc reference at https://zoom.github.io/rivet-javascript/modules.html.